Priya, a platform engineer at a game studio, pointed a new team area's safety-related data at her studio's own storage and left Anthropic's staff review switched on. The request failed with HTTP 400.

The code in `error.details.error_code` was `human_review_on_with_external_storage`. Create Workspace, the beta Claude API endpoint at `POST /v1/organizations/workspaces`, returns it when a Workspace would end up with two settings together: `inference_data_privacy.safeguards_storage` set to External Storage, and `inference_data_privacy.human_review` enabled. The first setting decides where the data retained by Anthropic's safeguards systems goes. Anthropic doesn't offer human review of data in a customer's own storage, so the combination is refused.

Priya can fix it in either of two ways: set `human_review` to `disabled`, or set `safeguards_storage` to `internal`. Disabling human review needs Anthropic's approval for the organization. The `inference_data_privacy` field requires `efs-2026-10-01` in the `anthropic-beta` header.